# The login side of connector sign-up with Claude

Signing in with Claude, a Beta Service whose behavior can change, lets new users create an account with your product while adding your remote connector in Claude. Claude shows them a dialog box, and choosing **Continue with Claude** sends the browser to your authorization endpoint with a hint attached:

```text
https://auth.example.com/authorize?response_type=code&client_id=CLAUDE_CLIENT_ID&...&idp_hint=claude
```

`CLAUDE_CLIENT_ID` stands for the ID by which your server knows Claude as a client. Your OAuth app in the Claude Console has its own client ID, which isn't the one in this URL.

The hint gives you two choices. You can redirect immediately to Claude's approval page, where the person approves the sign-in. Or you can show an optional Continue with Claude page first, holding a single button labeled with one of the allowed phrases. Put your product's name on that page: a visitor might have come from a plugin, meaning a bundle of connectors and tools, that someone else published.

Your regular login page still has work to do. It needs a Claude sign-in button beside the other options, since anyone who signed up with Claude has no password with you and depends on that button to come back. It must also keep serving people who are never shown the dialog box. Make a plan as well for people who lose access to Claude.

Any of these pages might appear in a small browser window or in a phone's browser, so test them at that size.